Which Claude Tag channel setting can you leave out of Terraform without losing it? The Anthropic provider clears five omitted settings (`enabled`, `instructions`, `model`, `environment_id`, and `guest_policy`), but a channel's reply mode isn't on that list. Whatever value it had before the apply stays in place when the configuration doesn't mention it. That setting, part of the beta Claude Tag API for Claude Enterprise organizations, is named `reply_mode`.